A florist-wholesale platform writes bouquet descriptions with Claude and wants each flower shop to pay for its own usage. Drafting setup instructions, the developer starts listing things a shop must create inside its own Anthropic account, including an app registration and a customer record.

Those items belong on the platform's side. In Claude Platform OAuth, a billing link involves two Claude organizations, meaning organization accounts with Anthropic: the platform's and the shop's. The platform's own organization holds the OAuth app (the registration identifying the product to `auth.claude.com`), the user profiles (one record standing for each shop), and the operator service account (the non-human account the back end authenticates as to bill a shop). The resulting connection ties the shop's organization to its user profile.

Claude Platform OAuth is a Beta Service, so endpoints, parameters, and behavior can change, and it might not suit production use.